Two routes put an undocumented field into a JSON request body when you call the Claude API through the Anthropic Go SDK. One works at the call: pass the request option `option.WithJSONSet()` after the params argument, as below with made-up `Foo` types. The other works on the params struct itself, where you call `SetExtraFields`. Query-string parameters are a separate case, handled by `option.WithQuery()`.

```go
client.Foo.New(context.Background(), params, option.WithJSONSet("data.last_name", "Doe"))
```